To call the Claude API without creating, copying or rotating a key, use a method that issues a short-lived access token tied to a single workspace of your Claude Console organization. Three methods work this way: CLI sign-in on your own computer, Workload Identity Federation in CI or on a server or cluster with an identity provider, and App Attest in an iOS or macOS app.